A platform lead at an online retailer is planning how her team will use Claude's browsing actions. She asks whether settings exist only for browsing as a whole or whether a single action, such as locating elements or reading page text, has its own place for adjustments.

The Claude API's beta Messages reference defines config override objects for individual actions of the browser toolset. `BetaBrowserFindConfig` holds the overrides for `find`, the action that locates elements from a natural-language description. `BetaBrowserFormInputConfig` does the same for `form_input`, which sets the value of a form element. `BetaBrowserGetPageTextConfig` belongs to `get_page_text`, which returns a page's visible text as plain text.

These config objects are separate types from the input objects, such as `BetaBrowserFindInput`, that carry the arguments of a call. Her team can look up an action's overrides under the type named after that action.